Honeycomb, New Relic, Dynatrace, and Datadog are observability platforms that Anthropic counts as partners for Claude OpenTelemetry traces. Datadog is described as AI-powered observability and security. Dynatrace is presented as observability built for the age of AI, New Relic as an intelligent observability platform, and Honeycomb as an observability platform for the new shape of software. Each can receive traces that the Claude API and the Anthropic SDK send over the OpenTelemetry Protocol (OTLP).